A flowchart on the whiteboard of a digital scrapbooking startup shows every record that Anthropic keeps outside the company's encryption key passing through one box, labeled "a person decides." The developer drawing it wonders whether any path skips that box.

One does. On Claude Platform with customer-managed encryption keys (CMEK), Anthropic may preserve specific records under Anthropic-managed encryption in three narrow cases. Outside of CSAM screening, that preservation requires a human reviewer's explicit decision, and it follows Anthropic's retention policy for commercial data. CSAM screening is the exception to the human-decision requirement, so the chart needs a separate branch for it. Both branches can then join at the same final box, because every instance of preservation generates a Compliance API Activity Feed event with a reason code that conveys its purpose.